`client.beta.sessions.events.send` is the Python SDK method that delivers events to a Claude Managed Agents (beta) session, and it is how you interrupt one session thread, the place where a single agent works. Its first argument is the session ID. The thread ID travels inside the event, under `session_thread_id`:

```python
client.beta.sessions.events.send(
    session.id,
    events=[{"type": "user.interrupt", "session_thread_id": thread.id}],
)
```

Dropping `session_thread_id` from this event would interrupt every non-archived thread, the primary one too.